Some inconsistency and some historical accidents are accepted in the Model Context Protocol (MCP) as the price of adoption and usability. Theoretical elegance is not pursued at the cost of real-world utility, and a "good enough" design gets consideration whenever the "correct" one causes friction for implementers. MCP's design principles label this approach to tradeoffs "pragmatism over purity."